Three date columns confuse the reviewer of a biotech lab's training spreadsheet, and the developer has to label each one. All three come from a Claude Academy enrollment read through the Admin API, and all are in UTC:

```json
{
  "created_at": "2026-10-03T16:20:00Z",
  "updated_at": "2026-10-04T09:12:30.500000Z",
  "badge_issued_at": null
}
```

`created_at` suits the label "First enrolled". For an enrollment that came from Skilljar, the former course site, it holds the date from there. `updated_at` suits "Record last changed": it is whichever happened latest among Claude Academy recording the enrollment, its status or badge last changing, and the member moving it to your organization. `badge_issued_at` suits "Badge earned", and it is `null` when the member doesn't have the course's badge, so that cell stays blank. The lab should mark the columns as UTC or convert them to local time.